Seventeen tools make up the full set offered by one patent and invention management plugin in the Claude marketplace, Lightbringer. Eight of them concern inventions. Patent reviews account for three (`list_reviews`, `get_review`, `respond_to_review`) and comments for two (`add_comment`, `reply_to_comment`). The last four are `check_task_status`, `fetch`, `search`, and `whoami`.